Two third-party attacks on webhook receivers are treated separately in the MCP Events Extension (SEP-3415, Final, created 2026-10-05). In flooding, an attacker subscribes with a victim's URL and every POST lands on the victim, signed or not, so that attack is closed by mandatory endpoint verification. In deception, an endpoint is fooled into trusting a delivery it never asked for. The defense there has to show that this endpoint originated the subscription, and not merely that the server sent the message. The mechanism that supplies that proof is the webhook HMAC signature.